**Q: I only want to display the list of breakout rooms and who's been put in each one. I'm not changing anything. Am I right that the Data role is the one for this in the Zoom Windows Meeting SDK?**

You're right. The breakout room Data role, whose interface is `IBOData`, reads breakout room info, user assignments and names. Those are the things your display needs.

The Zoom plugin's breakout rooms guide, in Anthropic's `knowledge-work-plugins` repository, lists Data in all three of its typical role combinations: host, co-host and regular participant. The SDK hands over the interface in a callback whose name says "DataHelper", and the guide's example stores it like this:

```cpp
void onHasDataHelperRightsNotification(IBOData* pDataHelperObj) override {
    std::cout << "[BO] Received DATA role" << std::endl;
    m_boData = pDataHelperObj;
}
```